To save memory and chats from Claude Cowork's retired Dispatch beta, start at the machine you used with Dispatch. Launch Claude Desktop there under the Claude account you had been using, then open Settings > Desktop app. The buttons you want, "Copy to project" and "Download files," are on the card titled "Dispatch is going away." They stay available for a minimum of 30 days from the time your notice appears, subject to your plan and your organization's restrictions.